An IT administrator at a company that uses Zendesk is asked where the model behind Zendesk's custom agents actually runs, and whether turning them on brings in another cloud provider. Zendesk serves Claude through Amazon Bedrock because it already runs its infrastructure on Amazon Web Services (AWS). The choice came down to security and data locality. Zendesk keeps model processing in the AWS hosting regions it already uses, which helps it meet customers' data-residency and governance requirements, meaning their rules on where data is kept and how it is controlled. Zendesk says this also means its customers don't have to approve or manage an additional cloud subprocessor, another cloud company that processes data on Zendesk's behalf.